Devon owns a bicycle repair shop. Some customers find him on their phone's map, while others mention that a chatbot recommended a shop nearby. Before connecting a tracking service to Claude, he wants to confirm that it covers both kinds of search, including Apple's map and the chatbots he has heard named.

The Local Falcon plugin in the Claude marketplace supports seven platforms. Two are local search platforms: Google Maps and Apple Maps. The other five are AI search platforms: Google AI Overviews, Google AI Mode, ChatGPT, Gemini, and Grok. Apple Maps is therefore covered, and so are ChatGPT, Gemini, and Grok. The plugin is an MCP server that connects Claude to a Local Falcon account, and its listing describes it as a way to monitor and improve visibility across these AI search platforms and in local search.